**I assumed search results in the email-agent demo's actions use camelCase, so I wrote `email.messageId` and `email.bodyText`. Right names?**

No. The example action templates in the email-agent demo (anthropics/claude-agent-sdk-demos, TypeScript) read the emails returned by `context.emailAPI.searchWithGmailQuery` through snake_case fields: `message_id`, `subject`, `body_text`, `from_address` and `received_at`. The methods on the handler's `context` are camelCase, which makes the mix-up easy, but the email fields follow the other convention.

```typescript
const emails = await context.emailAPI.searchWithGmailQuery(query);
for (const email of emails) {
  const date = new Date(email.received_at).toLocaleDateString();
  context.log(`${date} ${email.from_address}: ${email.subject}`);
  const text = `${email.subject} ${email.body_text}`.toLowerCase();
  await context.starEmail(email.message_id);
}
```

In your code, `email.messageId` becomes `email.message_id` and `email.bodyText` becomes `email.body_text`.